Even when advised that damage is possible, the copyright holder and contributors of the query string code in `src/internal/qs` of anthropics/anthropic-sdk-typescript are, by the terms of its license, not liable for damages arising from its use. The exclusion covers direct, indirect, incidental, special, exemplary and consequential damages, such as loss of use, data or profits, or business interruption. Warranties are disclaimed as well, whether express or implied, among them merchantability and fitness for a particular purpose, and the software is provided "AS IS". These terms come from the BSD 3-Clause License, stored at `src/internal/qs/LICENSE.md`.